To keep prompt text from passing through a collector pipeline when Claude Code runs with `OTEL_LOG_USER_PROMPTS=1`, delete the two attributes on `user_prompt` events that hold it. Removing one isn't enough, since `prompt` and `prompt_text` each carry the text. In the OpenTelemetry Collector, an `attributes` processor does the job:

```yaml
processors:
  attributes/drop-prompt-text:
    actions:
      - key: prompt
        action: delete
      - key: prompt_text
        action: delete
```

Add the processor to every pipeline that should strip the text.